# Briefing for a network engineer: why the sandbox rules don't see web traffic

You maintain the network rules for the sandboxes of a self-hosted Claude Managed Agents server, and the operator plans to enable `web_search` and `web_fetch`, the tools that let agents search the web and read pages. Your rules will have no effect on either one. The inference provider carries out each search and each fetch, outside the sandboxes.

The closest equivalent to your rules lives in the server's settings file. The operator can set `web_tools.allowed_domains`, which confines agents to the listed domains and their subdomains, or `web_tools.blocked_domains`, which shuts out the listed domains. It is one or the other, since the two lists can't be used together. These lists govern what agents read. A search query reaches the search service no matter what either list contains, and it can carry text from the session.

Two other features address what the lists leave open:

- **Permission policies.** In Claude Managed Agents, these can require approval before an agent runs a search or fetches a page.
- **An MCP server run by your organization.** If queries and URLs have to remain under the operator's control, this is how agents should reach the web, in place of the built-in tools.

Where no such requirement exists and agents simply need to research a topic or consult current documentation, `web_search` and `web_fetch` are the intended choice.